Support staff for a Java appointment-reminder product can export a small troubleshooting file, and one field in it is the address used for Claude calls. The export code fills that field with `backend.getBaseUrl()`. After the SDK upgrade, the method can't be found.

The Claude API Java SDK release for API version `2026-10-21` removes `getBaseUrl()` from two backend classes, `AnthropicBackend` and `FoundryBackend`. Both offer `baseUrl()` as the call to use.

```java
// v2
backend.getBaseUrl();

// Release for 2026-10-21
backend.baseUrl();
```

If the reminder product uses `AnthropicBackend`, this is a pure rename: `baseUrl()` returns the same value that `getBaseUrl()` did, and the exported file looks unchanged. With `FoundryBackend`, `baseUrl()` returns the URL that requests go to. That is the base URL you set or the one built from the resource, and it ends in `/anthropic`, so review any code that depends on the exact text.